# Cache, token bucket and edge: three controls compared

Anything on the internet can reach an authless StreamableHTTP MCP server, which asks callers for no token. The abuse-protection reference in the `build-mcp-app` skill of Anthropic's `mcp-server-dev` plugin lists what is at stake: compute, upstream API quota consumed by the server's tools, and egress bandwidth for large `callServerTool` payloads. It describes three controls and gives each a different job.

| Control | Where it runs | Role |
|---|---|---|
| LRU cache of upstream responses | In the server process | Primary cost control for tools that wrap a third-party API |
| Tiered token bucket | In each replica | Per-replica backstop |
| Edge enforcement | Cloudflare or Cloud Armor, for example | Limits that hold across replicas |

**The cache.** An LRU (least recently used) cache is keyed on the normalized query, with a time to live measured in hours and no secrets in the key. Repeat queries become free, and the cache absorbs a thundering herd of requests.

**The token bucket.** The reference's TypeScript pairs an `ANTHROPIC_CIDRS` list of Anthropic's egress ranges with two tiers. The `anthropic` tier is one shared pool with `capacity: 600` and `refillPerSec: 100`. The `other` tier applies per IP address, with `capacity: 30` and `refillPerSec: 2`.

**The edge.** Because the in-server bucket covers only its own replica, the reference assigns cross-replica enforcement to the edge, an arrangement that lets the containers remain stateless.

On ordering, the reference states: "Rate limits are the safety net, not the first line."